The "Share" button in Claude Whiteboards (beta) brings people onto a board: open the board and click it. Someone outside your organization can join when you invite them by email. On Team and Enterprise plans there is a condition for that: the setting "Email invitations outside your organization" needs to be on in Organization settings > Artifacts.